**Prerequisites check before a team workshop on Claude async tools**

*Next week I'm walking colleagues through Anthropic's tutorial on building an async tool loop. Some use Python and two use C#. What should everyone have installed?*

Ask everyone for two things: the latest version of the SDK for their language, and a credential that the SDK can find. On their own computers, signing in with the CLI provides that credential, and other credential types are available as well. The two C# developers also need .NET 9 or later.

No real test suite is needed. The slow tool, `run_tests`, is a stand-in that sleeps for 10 seconds and returns a fixed summary. The tutorial takes about 15 minutes, and it builds a loop that runs a slow tool in the background while calling the Messages API directly, on a model that supports async tools.